**Decision guide: when to build a knowledge graph with Claude**

Some questions about a document collection have an answer that sits in no single document. "Who works with people who worked on project X" and "which vendors are connected to this incident" are two examples. The facts are scattered across unstructured files and have to be linked one after another, and retrieval-augmented generation (RAG) won't chain them for you. A knowledge graph fits this case: entities are stored as nodes and typed relations as edges, so a multi-hop question becomes a traversal of the graph. The Claude Cookbook guide "Knowledge graph construction with Claude", published on March 23, 2026, builds one from unstructured text, with Claude doing entity extraction, relation mining, deduplication and multi-hop graph querying.

Three checks help with the decision.

*Does the question span documents?* If answering it means following a link from one document's facts to another's, a graph is the structure you need.

*Do you have labeled data?* You don't need any for extraction. The older route required training a named-entity recognizer on your domain, training a relation classifier, writing heuristics for entity resolution (deciding which names refer to the same thing), and maintaining all three whenever the data shifted. With Claude, each of those stages is a prompt.

*Do you have a graph database?* You can start without one. The guide's Python code runs entirely in memory, and its setup imports the networkx library. When the project has to scale, the same techniques transfer directly to Neo4j, Neptune or a Postgres adjacency table.